`claude-opus-4-5-20251101` and `claude-mythos-preview` are the two Claude models listed as Deprecated, which means still functional but no longer recommended. Anthropic deprecated `claude-opus-4-5-20251101` (Claude Opus 4.5) on November 23, 2026, and its retirement date on the Claude API is January 22, 2027. `claude-mythos-preview` was deprecated on June 9, 2026, with a retirement date still to be announced.